**Q: Our cost data is patchy. How does the Claude for Manufacturing morning report put dollar figures on losses when a cost is missing?**

It says openly what it could not price. The daily-production-report skill in Anthropic's Claude for Manufacturing plugin normally prices scrap and downtime in dollars, with the rate assumption stated, and it has a rule for each missing input:

- **No standard cost available:** Claude reports scrap in units and says it could not be priced.
- **No downtime cost rate:** Claude prices scrap only and states that downtime is unpriced.

In either case, the report names the loss that carries no dollar figure.